"Streaming thinking summaries" is an example in the Claude Platform thinking documentation. It shows a summary of Claude's thinking as that summary arrives, and then it shows the answer. Thinking is the work that Claude does before it answers. The text that the example displays is a summary rather than the raw thinking: a different model writes it from Claude's full thinking and keeps the key ideas.